`anthropic_beta_deployment`, `anthropic_rate_limits`, and `anthropic_workspace_rate_limits` are three Anthropic Terraform provider types whose availability differs between two cloud platforms. The first is a Claude Managed Agents resource for deployments and calls a beta API. The other two are data sources. All three are usable on Claude Models on Google Cloud (Anthropic managed). None of them is among the types that the provider lists as usable on Claude Platform on AWS.